**`sources.model.slack_channel` and `sources.reply_mode.slack_channel`**

`slack_channel` is one of the settings levels listed under `sources.model` and `sources.reply_mode` in the `anthropic_beta_claude_tag_slack_channel` data source, part of the Anthropic Terraform provider. That data source reads a Slack channel set up for Claude Tag, and its `sources` attribute says which level each setting's value comes from. The `slack_channel` level holds a single read-only string, `slack_channel_id`, which is the channel's identifier and starts with `slch_`.

```
sources.model.slack_channel.slack_channel_id        # "slch_..."
sources.reply_mode.slack_channel.slack_channel_id   # "slch_..."
```